# Three Sonnet models, three answers about turning thinking off

*A conversation between two developers who maintain a product-tagging job on the Claude Messages API.*

**Dana:** The job runs on Claude Sonnet 5, `claude-sonnet-5`, and sends `thinking: {"type": "disabled"}`. Why did we add that?

**Ravi:** Sonnet 5 uses adaptive thinking whenever the `thinking` parameter is missing. Adaptive means Claude determines when and how much to think. We wanted no thinking for tagging, and `disabled` turns it off on that model.

**Dana:** I changed the ID to `claude-sonnet-5-5` and got a 400 error.

**Ravi:** Claude Sonnet 5.5 rejects the `disabled` type. It thinks adaptively by default too, but its switch is `between_tools`. That type removes up-front thinking, the thinking that comes ahead of the response. Send it at `high` effort or below, and put nothing else in the object, because the type takes no other field:

```json
{
  "model": "claude-sonnet-5-5",
  "max_tokens": 1024,
  "thinking": {"type": "between_tools"},
  "output_config": {"effort": "low"},
  "messages": [{"role": "user", "content": "Tag this listing: oak desk, 120 cm."}]
}
```

**Dana:** Does `disabled` work on any other model with thinking on by default?

**Ravi:** Claude Haiku 5.5 (`claude-haiku-5-5`) and Claude Opus 5 (`claude-opus-5`) take it at `high` effort or below.

**Dana:** What if we skip ahead to Claude Sonnet 5.6?

**Ravi:** On `claude-sonnet-5-6` adaptive thinking is always on, with no off switch. The same holds for Claude Opus 5.6 (`claude-opus-5-6`) and Claude Opus 5.5 (`claude-opus-5-5`).

**Dana:** Then how do we keep thinking light there?

**Ravi:** With `effort` in `output_config`, which steers depth in adaptive mode in place of a token budget. From least thinking to most, the levels are `low`, `medium`, `high`, `xhigh` and `max`. Support for the top two varies by model.